`usage` on a `span.outcome_evaluation_end` event reports token counts in Claude Managed Agents (beta). The event marks the end of one evaluation of an outcome, which is a task that a grader scores against a rubric. The object has four fields: `input_tokens`, `output_tokens`, `cache_creation_input_tokens` and `cache_read_input_tokens`. An example value looks like this:

```json
{
  "usage": {
    "input_tokens": 2400,
    "output_tokens": 350,
    "cache_creation_input_tokens": 0,
    "cache_read_input_tokens": 1800
  }
}
```